Rafael maintains the outbound proxy at a small design agency, and his rule matches one exact API path. A developer on a Max plan who uses a custom certificate reports that some Claude Code requests no longer match it.

Claude Code 2.1.352 explains why. For Pro, Max and Ultra sessions with custom certificate or TLS settings, some model requests now use paths under `/v1/messages/`. The same changelog announced a wider change: on January 5, 2027 or later, all paid subscriptions behind a proxy or a custom CA (certificate authority) will send some requests to paths under `/v1/messages/`.

Anthropic's instruction is the same for both: proxy rules should match this prefix rather than a single exact path:

```
/v1/messages
```

Updating the rule to a prefix match fixes today's case and prepares for the later one.